After each recipe-database query, a meal-planning agent's code appends a homemade note estimating how much space is left. The agent runs on Claude Haiku 4.5, and the note duplicates something the Claude API already provides.

With context awareness, Claude Haiku 4.5 and Claude Sonnet 4.5 get an update following every tool call:

```xml
<system_warning>Token usage: 35000/200000; 165000 remaining</system_warning>
```

The line carries three numbers: 35000 tokens used, a total of 200000, and 165000 still free. Image tokens are included. The model can manage a long task against that remainder instead of guessing.

The API inserts the tag automatically, developers never send it themselves, and other models do not receive it. Claude Sonnet 4.5 is retired on Anthropic-operated platforms; partner-operated platforms set separate retirement schedules.